# A skill that pre-approves too much

Jonas maintains a plugin for data analysts. To cut down on interruptions, one of its skills pre-approves tools for running commands and changing files. He recently pinned the MCP server's npm packages with a `package-lock.json`, a route open to him because his organization has Verified status. Now the developer portal's validation for the Claude plugin directory blocks the plugin with **Pre-approved tools are limited beside a dependency install**.

The cause is `allowed-tools`, the setting in skills and commands that lists pre-approved tools. A plugin that pins npm packages with a lockfile must limit `allowed-tools` in its skills and commands to Read, Grep, Glob and LS, and validation blocks any other tool. Jonas goes through every skill and every command, removes all tools outside those four, and selects **Validate** again before submitting.